# Worked example: testing a telemetry destination and adding a workspace (Anthropic Python SDK, beta)

An administrator wants to test one of the organization's telemetry destinations, add a workspace to it, and then look at the destination's workspaces. In the Anthropic Python SDK this work goes through the beta resource `client.beta.organization.telemetry_destinations` and its nested `workspaces` resource. Here `client` is an SDK client, and `destination_id` and `workspace_id` hold the two identifiers.

```python
destinations = client.beta.organization.telemetry_destinations

destination = destinations.retrieve(destination_id)
test_result = destinations.test(destination_id)

added = destinations.workspaces.add(workspace_id, destination_id=destination_id)
workspaces = destinations.workspaces.list(destination_id)
```

The first call, `retrieve(destination_id)`, is GET /v1/organizations/telemetry_destinations/{destination_id} and yields a `BetaTelemetryDestination`. That type also comes back when a destination is made with `create(**params)` (POST /v1/organizations/telemetry_destinations) or changed with `update(destination_id, **params)` (POST /v1/organizations/telemetry_destinations/{destination_id}).

Next, `test(destination_id)` posts to /v1/organizations/telemetry_destinations/{destination_id}/test. Its result has a type of its own, `BetaTelemetryDestinationTestResponse`.

Adding the workspace uses the signature `add(workspace_id, *, destination_id)`. The workspace goes first, and the bare `*` makes `destination_id` keyword-only, so it must be passed by name. The request is POST /v1/organizations/telemetry_destinations/{destination_id}/workspaces/{workspace_id}, and `added` is a `BetaTelemetryDestinationWorkspace`.

Listing works differently: `workspaces.list(destination_id, **params)` takes the destination as its first argument. It reads GET /v1/organizations/telemetry_destinations/{destination_id}/workspaces and returns a `SyncPageCursor[BetaTelemetryDestinationWorkspace]`.

To take the workspace off the destination later, the administrator calls `remove(workspace_id, *, destination_id)`, which has the same argument order as `add`. It sends DELETE to the path that `add` used and returns a `BetaDeletedTelemetryDestinationWorkspace`:

```python
removed = destinations.workspaces.remove(workspace_id, destination_id=destination_id)
```